Settings > Usage, for a member on a usage-based Claude Enterprise seat, lists spend this month, any monthly spend limit set for that member, and when it resets. It also shows the member's share of requests by product and by model for the month, plus the devices signed in to the account, with the option to sign out of other browsers and apps listed there. The product and model shares disappear if the organization has turned off the organization-wide Member analytics setting.